**Q: When I select text in Claude Code's fullscreen view I'm often off by a character or two, or the part I want runs past the screen. Can I stretch the selection with the keyboard?**

You can, by holding Shift with the navigation keys. In the `Scroll` keybinding context, available when fullscreen rendering is enabled, Shift+Left and Shift+Right run `selection:extendLeft` and `selection:extendRight`, extending the active selection by one column.

Shift+Up and Shift+Down run `selection:extendUp` and `selection:extendDown`, which extend it by one row and scroll the viewport when the selection reaches the top or bottom edge. To reach either end of the line, Shift+Home runs `selection:extendLineStart` and Shift+End runs `selection:extendLineEnd`.